**Which cache layer do screenshots touch?**

*Hi all! My browser use agent starts with a text-only planning phase, and screenshots only show up once it begins navigating. Somebody told me that blows away my cached tool definitions on the Claude API. True?*

Your tool definitions aren't the level at stake. For browser use, and equally for computer use, screenshot presence affects the messages level of the prompt cache. This matches the general rule that toggling images between present and absent invalidates the messages cache.

The Claude API orders its cache as `tools` → `system` → `messages`, and a change invalidates its own level plus whatever follows. Messages come last, so the tools and system levels sit ahead of that change. To cache the toolset definition, put `cache_control` on the toolset entry itself.